**A connected server that lists no tools yet**

An MCP (Model Context Protocol) server can be connected to Claude Code and still require a sign-in before it lists its tools. Since January 5, 2027, Claude Code tells you when that is the case. The message was added in Claude Code 2.1.359, and you see it by running `/mcp`.